The "don't brief it for me" rule is a hard rule of the case-brief skill in the law-student plugin of anthropics/claude-for-legal. It rests on one sentence: "A brief you didn't write is a brief you won't remember." Under the rule, every mode of the skill defaults to scaffolding the student's writing. The skill produces a template with questions, the student fills in each part, and the skill then reviews the work, pushes back and suggests what is missing.